Script readers at a small film studio use a coverage tool in which a helper agent assesses each screenplay. Its instructions say only to send the assessment to the lead agent. The developer connects to the helper's feed, asks for live text, and receives not one fragment before the finished assessment lands.

The connection is correct. On Claude Managed Agents (beta), the request below opts a subagent's thread stream into previews:

```
GET /v1/sessions/{sid}/threads/{tid}/stream?event_deltas%5B%5D=agent.message
```

Previews exist only for plain assistant text. A subagent's reply to its coordinator travels as an `agent.thread_message_sent` event, and that event is never previewed. A worker whose entire output is that reply has nothing to stream, even with the right opt-in on the right thread. The remedy lies in the prompt: the helper must write its assessment as a plain assistant message in its own thread before reporting.